**Q: I want to start using Claude for my own stuff, not as part of a company rollout. Is there any learning material aimed at one person like me?**

Yes. Claude Academy has a collection called "Claude for personal use," and it is built around the individual. Its stated aim is to help you make Claude part of how you think, learn, and get things done. You don't need prior experience to begin, because the collection starts from your very first conversation with Claude. You can find it at academy.claude.com/collections/claude-for-you.